**If a teammate deletes a resource block from our EFS Terraform, `prevent_destroy` still saves us, right?**

No, and that's the catch. In the Terraform for a Claude Platform Enterprise Frontier Safeguards (EFS) S3 bucket, `prevent_destroy = true` guards the ownership controls, public access block, versioning, encryption, lifecycle configuration, all four inventories and the bucket policy, as well as the bucket and key. Terraform rejects plans that delete or replace them only while their blocks stay in the file. Remove a block and the next apply destroys what it described. To keep a resource but stop managing it, run `terraform state rm` on it first.

The IAM roles and their policies have no such marking.